Cache-breakers are mid-task changes that stop a Claude API request from reusing its prompt cache. They include dynamic content above a breakpoint, changing `thinking` or top-level `effort` between requests (treat either as starting the cache over), setting or changing a structured-output format, switching `speed`, changing a task budget mid-task, and every context-editing pass. Switching models also breaks it, because caches are per-model. When the API drops a thinking block, the messages cache changes from that block onward.